**True or false: code execution, containers and Agent Skills in the Anthropic Go SDK**

Each statement concerns the Claude Messages API as called from Go. Decide before reading the answer.

**1. Listing a skill in `Container` is all that an Agent Skills request needs.**
False. The request must declare a code execution tool as well, for example `{OfCodeExecutionTool20260521: &anthropic.CodeExecutionTool20260521Param{}}` in `Tools`.

**2. `SkillID` and `Version` are both wrapped with `anthropic.String`.**
False. Only the version is wrapped. An element of `[]anthropic.SkillParams` reads `{Type: anthropic.SkillParamsTypeAnthropic, SkillID: "pptx", Version: anthropic.String("latest")}`.

**3. A program with no skills can keep its code execution files for the next request by sending back the container id.**
True. It uses `anthropic.MessageCreateParamsContainerUnion{OfString: anthropic.String(id)}`. The same variant serves a `pause_turn` continuation when no skills are loaded.

**4. On a `CodeExecutionToolResultBlock`, every `b.Content.Type` other than `"code_execution_result"` is an error.**
False. `"encrypted_code_execution_result"` is a second non-error type. `b.Content.ErrorCode` is the field to read once the type matches neither. The rule for a `BashCodeExecutionToolResultBlock` is simpler: read `ErrorCode` whenever the type differs from `"bash_code_execution_result"`.

**5. `client.Files.Download` hands back a byte slice ready to write.**
False. The result is an `*http.Response`. Given `file` from that call, create the destination with `out, err := os.Create(id)`, stream with `io.Copy(out, file.Body)`, then call `file.Body.Close()` and `out.Close()`. Test the errors returned by the download, the create, the copy and `out.Close()`.